**Can `TUNNEL_TOKEN` go stale? I set it once for our Claude Platform MCP tunnel and figured it could never be the culprit.**

It can expire, so don't rule it out. A `TUNNEL_TOKEN` that is missing, expired or copied incorrectly is a common reason an MCP tunnel on Claude Platform (research preview) won't connect. Begin with the logs from cloudflared, the component that makes the outbound connection to the tunnel edge. Then confirm that the token is set, is still valid, and was copied exactly. If the token checks out, the other common cause is a firewall blocking outbound TCP/UDP on port 7844 to the tunnel edge.